**Our agent generates reports we have to keep after its container exits. Where should it write them?**

Mount a dedicated volume for that output. When a Claude Code or Agent SDK agent's files must be fully persistent, a dedicated volume is the option to use, with one caution: keep it separate from sensitive directories.

The other writable options serve different goals. A `tmpfs` mount exists only in memory and is cleared when the container stops, so your reports would be lost. An overlay filesystem holds changes in a separate layer that you inspect and then apply or discard, which is meant for cases where you want to review writes before persisting them.